The output printed by the sandbox of Claude Platform's code execution server tool sits at `block.content.stdout` in the Anthropic Python SDK, on blocks whose type is `"bash_code_execution_tool_result"`. The call that produced it lives in a `"server_tool_use"` block, and Claude's final answer lives in a `"text"` block. Iterating over the response content collects all three:

```python
import anthropic

client = anthropic.Anthropic()

response = client.messages.create(
    model="claude-opus-5",
    max_tokens=1024,
    tools=[{"type": "code_execution_20260120", "name": "code_execution"}],
    messages=[{"role": "user", "content": "Calculate the mean of [1, 2, 3, 4]"}],
)

for block in response.content:
    if block.type == "bash_code_execution_tool_result":
        print(block.content.stdout)
    elif block.type == "server_tool_use":
        print(block.name, block.input)
    elif block.type == "text":
        print(block.text)
```